Each run of a Claude-powered subtitle translator's eval produces two things: a manifest with one overall score, and `results.jsonl`, which holds a value for every instance. To save time, the developer's progress dashboard displays the manifest's number.

When hill-climbing with `/claude-api hillclimb` (changing a Claude app and re-running a fixed eval in rounds), the number to report should be recomputed from the per-instance values in `results.jsonl`. The aggregate field in the manifest is not to be trusted. Mixups such as summing where a mean was intended produce spectacular phantom results, and they look exactly like a breakthrough until someone checks by hand.

The fix is to load the per-instance values, aggregate them directly into the metric being reported, and put that figure on the dashboard. This recomputation is one of the checks that must pass before round 1.